The single-lever rule limits each round of a Claude cost-reduction search to moving exactly one axis, such as the model, the effort level or the prompt. It is paired with a frozen arm, and its full wording is "one lever per round, frozen arm". Its purpose is attribution: any win or regression in the round can be traced to the one change that was made.